**Q: The Unstructured Foundation plugin is search-only over MCP, right? I'd have to set up sources and check on processing some other way?**

No, it covers more than search. The Claude marketplace listing for Unstructured Foundation on claude.com says that the plugin provides MCP (Model Context Protocol) access to four capabilities:

1. Source setup
2. Processing status
3. Document search
4. Document retrieval

The two tasks you mention, setting up sources and checking on processing, correspond to the first two items, so both are within what the plugin offers over MCP. Search is the third item, and the listing names document retrieval as a separate fourth capability alongside it.